**Decision guide: preparing your own target for Binder Gauntlet**

Binder Gauntlet is the de novo miniprotein binder design skill in Anthropic's `anthropics/life-sciences` Claude Code marketplace. After a first run on its public sample, these questions decide what to prepare for a target of your own.

**Does the declared use case cover the work?** The template in `DECLARED-USE-CASE.md` describes computational design and in-silico screening against named targets, by protein-engineering and computational-biology staff, using open-source tools on compute you control. It excludes toxins, pathogen proteins and patient data, and it says that a protein scientist reviews every panel before anything is ordered or expressed. Adapt it to your real targets and team, which the guide says simplifies monitoring.

**Which construct would you express for an assay?** Supply exactly that sequence, and decide it before anything else, because every score is computed with this chain.

**Do deposited complexes exist?** If structures show the target with a natural partner or an existing binder, include them. They reveal the functional surfaces and provide positive controls that pass through the same screen as the designs.

**Should you build an alignment?** The guide recommends an a3m multiple-sequence alignment for the target, made ahead of time with the structure predictor's own tools, since some predictors score the target side better with it. The designed binder never has one.

**Does selectivity matter?** If it does, add the optional counter-target, a close homologue that the binder should not bind, and candidates are refolded against both.

**Do you know something the structures do not show?** A few optional sentences in the prompt can state the biologically important surface, epitopes your existing molecules cover, length or composition limits of your expression system, and the intended format: bare binder, Fc fusion or tracer.